Two numbers in a computational biologist's report seem to contradict each other. By sequence, his helical design looks more water-repelling than any drug in the comparison set; by surface, it looks ordinary.

Anthropic's binder-gauntlet back-tests page (`backtests.md` in anthropics/life-sciences) explains the mismatch. The Kyte–Doolittle scale, behind GRAVY (mean hydropathy) and the 7-residue hydropathy window, counts alanine as hydrophobic. The page's surface measures use F/I/L/M/V/W/Y residues and deliberately exclude alanine. Because helical de novo designs are often alanine-rich, a design can exceed every reference on GRAVY or on the 7-residue window while sitting inside the range on hydrophobic surface.

The advice has three parts: report both the sequence and the surface numbers, say which residues drive the sequence number, and let a solubility assay or a dedicated aggregation predictor settle the question.